**I'm building a little reminder app with Claude on Vertex AI. I asked it to set two reminders for the same date, and it set one, waited, and only then set the other. Did I break something?**

Probably not. The Claude Academy course "Claude with Google Cloud's Vertex AI" describes this exact behavior. In theory Claude can return one response with two tool use blocks, one per reminder. In practice it often sends separate responses: it makes the first tool call, waits for the result, and makes the second call in a follow-up message.

The cost is unnecessary back-and-forth between your server and Claude, since the two reminders don't depend on each other and could have been set simultaneously. The course's remedy is a batch tool, a tool you define that accepts a list of other tool calls.